`CMA_SANDBOX_WORKSPACE_KEEP` controls the idle limit for `/workspace` volumes when self-hosted Claude Managed Agents runs on Docker Compose. It goes in `.env`, and its default is 7 days. A volume past this limit can be deleted by a check that runs hourly or at a restart. Idle time can keep counting while an agent is paused, so the first check after an unpause can remove a volume that is over the limit.